OpenTelemetry support in Claude Managed Agents extends to sessions with async tools, with two gaps in which spans appear. The first gap is the script: in these sessions scripts make tool calls, and a script has no span. The second gap is any call that has no event, which has no span either. Monitoring that counts spans will not see those two things. Managed Agents is in beta under the header `managed-agents-2026-04-01`.